Claude achieved one of the highest performance scores on BigLaw Bench, as reported in Anthropic's case study on the legal AI company Harvey. BigLaw Bench is Harvey's proprietary benchmark of real-world legal tasks. Niko Grupen, Harvey's Head of Applied AI, put the result this way: "We found that Claude is one of the highest performing models on our evaluations." The case study does not name the Claude model version that was scored.